Retry count, request timeout, stream idle limit and upfront type checking each have two possible scopes in the Anthropic C# SDK: the whole client or one call. Their property names are `MaxRetries`, `Timeout`, `StreamIdleTimeout` and `ResponseValidation`. Setting one on the `AnthropicClient` configures the client. To adjust just one Claude API request, chain the call after `WithOptions`, as below, where `parameters` holds a `MessageCreateParams`:

```csharp
// Whole client
AnthropicClient client = new() { MaxRetries = 3 };

// One call
var message = await client
    .WithOptions(options => options with { Timeout = TimeSpan.FromSeconds(42) })
    .Messages.Create(parameters);
```